**Which API manages people in a Claude Enterprise organization?**

A developer who has scripted members and invites for a Claude Console organization will find the same `/v1/organizations/` paths when moving to a Claude Enterprise organization, because both organization types share those endpoints. What Claude Enterprise adds includes endpoints for groups and for custom roles, neither of which is offered to Claude Console organizations. Shared or Enterprise-only, all of these endpoints are parts of a single interface, the Admin API.